The Managed Agents API is where vaults are used, a vault being an end user's stored set of credentials for third-party services. That API has beta status for all models on three platforms: the Claude API, Claude Platform on AWS, and Claude Models on Google Cloud (Anthropic managed). Using vaults requires the `managed-agents-2026-04-01` beta header.